Suppose a concert ticket lookup bot has to keep thinking disabled on Claude Opus 5, a setting allowed only at effort `high` or below. Its developer sees two occasional faults: a seat search appears as plain text and never executes, and internal XML tags show up in replies to fans.

Keeping thinking on is the primary mitigation, but integrations that can't do so can use one combined instruction for both faults:

```text
When you use a tool, you may say a brief sentence first. If no tool can express what the user asked for, say so instead of guessing. Do not include internal or system XML tags in your response.
```

The first sentence permits the model to speak before a tool call. The second offers an alternative to forcing a call when no tool fits. The third is a general rule against internal tags, which works better than naming thinking tags specifically.